**Q: What shape does a client-side tool definition take in the Claude API?**

It is an object with three fields: `name`, `description` and `input_schema`. The schema describes the arguments. It has `"type": "object"`, a `properties` map that gives each parameter a `type` and a `description`, and a `required` list of parameter names.

Here is a shortened Python example with two parameters, based on an insurance quoting tool:

```python
TOOLS = [
    {
        "name": "get_quote",
        "description": "Calculate the insurance quote based on user input. Returned value is per month premium.",
        "input_schema": {
            "type": "object",
            "properties": {
                "make": {"type": "string", "description": "The make of the vehicle."},
                "year": {
                    "type": "integer",
                    "description": "The year the vehicle was manufactured.",
                },
            },
            "required": ["make", "year"],
        },
    }
]
```

A client-side tool is one that your application executes, so pass the list as `tools=TOOLS` to `messages.create` in the Anthropic Python SDK and implement the function yourself.